Microcopy that is clear, concise, consistent and brand-aligned is the aim of one skill, `ux-writing`. Looking after design tokens, component libraries and pattern documentation is the job of another, `design-system-management`. Judging a design's usability, visual hierarchy, consistency and adherence to design principles goes to a third, `design-critique`. Claude applies each of these bodies of domain knowledge automatically when it is relevant, and all three come with the Design plugin in Anthropic's `knowledge-work-plugins` repository.